**After moving off github.com**

An insurance company's repositories have just moved to a GitHub Enterprise Cloud tenant on `ghe.com`, and Farah must point Claude at the new location. The company uses Claude Desktop on third-party inference with the local GitHub connector, the GitHub server built into the app.

She adds the optional `host` field to the `managedMcpServers` entry, replacing `<tenant>` with the tenant's name:

```json
{
  "name": "GitHub",
  "server": "github",
  "clientId": "OAUTH_APP_CLIENT_ID",
  "host": "https://<tenant>.ghe.com"
}
```

The field holds a base URL. For a GitHub Enterprise Server instance, it looks like `https://github.example.com`, and for github.com it stays unset, as it was before the move. The URL must use HTTPS. If the address includes a port, the entry also requires `clientId`, the client ID of a registered OAuth app or GitHub App.